**An `slch_` identifier for the channel level of a setting**

The prefix `slch_` marks a channel's identifier in the Anthropic Terraform provider's Claude Tag schema, as opposed to Slack's own channel identifiers, which begin with `C` or `G`. Where the `anthropic_beta_claude_tag_slack_channels` data source reports the settings level of `guest_policy` or `instructions`, the channel level carries such an identifier in the read-only string `slack_channel_id`. That string belongs to the `slack_channel` member of `items.sources.guest_policy` and of `items.sources.instructions`.

```
items.sources.instructions
  slack_channel
    slack_channel_id   (String, read-only)  starts with slch_
```